**No Billing tab in my Claude for Government tenant admin portal. Is something broken?**

A missing tab doesn't have to mean a fault. Some tabs in the Claude for Government tenant admin portal appear in the navigation only when they are available to your tenant, which is your agency's overall deployment. **Billing** is one such tab. It is the page that shows each billing account's balance and sets spend caps limiting how much each organization can draw from the account. The navigation you see can therefore differ from what a tenant administrator at another agency sees, and **Billing** is only one example of a tab that may be absent.